**What outbound rules should the container running Claude's browser have?**

For a driver used with the beta browser toolset in the Anthropic Python or TypeScript SDK, give the browser's container an egress policy (outbound rules its network enforces) with three parts:

- **Internal addresses:** deny link-local and private ranges, for IPv6 as well as IPv4. The cloud metadata address `169.254.169.254` falls under this rule.
- **Destinations:** permit outbound connections to the hosts the task requires and to nothing else.
- **DNS:** let lookups go only to the container's own resolver.

When your rules match on IP addresses, resolve the hostnames you allow at the time the container starts. These rules cover requests that your driver's interception misses, and they cover name resolution, which the toolset's URL policy doesn't see.